A solo developer maintains a booking app and has no colleague with security training to look it over. She wants someone to study how the app fits together and find real weaknesses, and she doesn't want a pile of guesses.

The Claude Security plugin for Claude Code addresses this by putting a team of agents to work as security researchers on her codebase. The agents map the architecture, build a threat model and hunt across every component. Each finding is independently verified before it reaches the report.

Fixing is a separate, optional step. If she wants it, the plugin turns the confirmed findings into suggested fixes, delivered as targeted patch files. She reviews those files and applies them when she chooses. Both the scan and the patch job are available from the menu that `/claude-security` opens.